At a pottery supply wholesaler, the whole bridge between Claude and the warehouse app runs as containers on one machine, and that machine may have been breached. The developer needs the exact shutdown command.

The bridge is a Claude Enterprise MCP tunnel deployed with Docker Compose. As soon as the Owner has archived the tunnel, and not before, she runs this in the install's deployment directory:

```bash
docker compose down -t 0
```

Each other project from that deployment directory is stopped by name:

```bash
docker compose -p <name> down -t 0
```

These commands cut open calls. Waiting for the archive matters because an earlier stop could leave an attacker's tunnel client as the only one connected. If the saved log files haven't been copied to a safe system yet, she copies them right after the stop.